A freelance web developer was hired to add an equipment and connection test in front of a fitness studio's live browser classes. She had installed the Zoom plugin for Claude, which routes users to the right Zoom references, and wanted to know which of its skills the job involved and in what order.

The plugin's "Probe SDK Preflight Readiness Gate" use case gives a skill chain for this:

1. probe-sdk
2. zoom-meeting-sdk/web or zoom-video-sdk/web
3. zoom-general

The chain opens with probe-sdk, since Zoom's Probe SDK is what runs before users join or start, detecting device, browser, and network issues early. The second entry is a choice between two web skills, one for the Meeting SDK and one for the Video SDK. The developer takes whichever matches the studio's build. The list ends with zoom-general.